**Can Claude send mail or Teams messages through Microsoft 365?**

*I thought the Microsoft 365 connection in Claude Desktop on third-party inference was read-only, at least the hosted version. Can it actually send things?*

It can, with either connector: the remote one hosted by Anthropic or the local one built into the app. Write actions include sending mail, managing drafts and calendar events, working with files, and sending Teams messages. Whether they work depends on the write scopes approved in Microsoft Entra. With the remote connector, those scopes sit on Anthropic's connector app, and you control write actions either in Microsoft Entra or with the `toolPolicy` setting. If Claude can read but not send, check which write scopes have been approved.